**What to check before a Claude connector can be tested for sign-up**

To try the beta **Continue with Claude** sign-up on your connector, one Claude account needs the Admin role in the Console organization plus a claude.ai role that manages the listing. The listing must be published and **Verified**, have no more than one server address, and set **Authentication requirement** to **Always required**. The connector must show no form in Claude ahead of connecting. A gap in any of these can explain why the connector or its **Test sign-in** button is missing under **Connectors** in the Claude Console.